Before lunch, Gareth wants to know whether he can run a full quality check on his legal-research assistant or should leave it for the afternoon. The end-to-end evaluation in the Claude Cookbook guide "Retrieval augmented generation" gives a reference point. In that evaluation, each question is answered by the pipeline and then graded by a judge model.

In the run recorded for the guide (July 2, 2024), with Claude 3 Haiku generating and Claude 3.5 Sonnet judging, the basic RAG pipeline took roughly 5 to 6 seconds per question across 100 questions. After the first ten it printed:

```
Processed 10/100 questions. Current Accuracy: 0.7000
```

The retrieval-only evaluation of the same 100 items finished in about 6 seconds. Running everything in full may hit rate limits depending on Gareth's usage tier, and he can skip the end-to-end step to conserve tokens.